**Applying house style to Claude for Legal output**

Two routes bring a legal team's house style into Anthropic's Claude for Legal plugins. One changes the skill: steps, gates and output format can all be edited in a fork, because every skill is a markdown file under `skills/`. The other leaves the skill alone and supplies material for it to pick up. Branded templates, house style and terminology go into the plugin's `CLAUDE.md` and its `references/` directory.